A help desk technician at an agency using Claude for Government gets a ticket from a program analyst. The analyst typed a question on the opening screen of Claude Desktop, expecting a plain conversation, and found himself in a session built for longer tasks with a workspace folder. He asks whether something is broken.

Nothing is broken. The behavior comes from the **Standard** home. With the Standard home in Claude Desktop on Claude for Government, a message sent from the home screen starts a Cowork session, provided the device can run Cowork. Cowork is the mode for longer tasks with a local workspace folder, while Chat is the mode for simple conversations. The technician confirms two things before closing the ticket: the analyst has the Standard home, and his laptop is able to run Cowork.